Event stream closure in self-hosted Claude Managed Agents gained two triggers that produce no error. Releases after 0.16.0 began closing a stream once 10 minutes pass without an event, and the agent's turn might still be running at that point. Releases after 0.17.0 began closing a stream 1 minute after the single sign-on token expires, while the turn continues. The remedy is the same in both cases: reconnect, using a fresh token if the old one expired, and list past events to recover whatever arrived during the gap.